A support engineer maintains a web file manager where some actions are reached only with the secondary mouse button. She wants to know whether a browser agent can perform that kind of click on a file row.

The browser toolset in the Claude Platform's beta Messages API includes a `right_click` tool, whose input type is `BetaBrowserRightClickInput`. It right-clicks either at a viewport coordinate or on an element by reference. The same API defines these two ways of saying where to act in `BetaBrowserClickTarget`. A coordinate is measured in viewport pixels from the left and top edges, the same frame as a full-viewport screenshot. A reference comes from a prior `read_page` or `find` result.

```json
{ "type": "coordinate", "x": 320, "y": 180 }
```

```json
{ "type": "ref", "ref": "ref_7" }
```